Samir wrote a pattern to pull the answer out of his agent's replies. It missed summaries spanning several lines, and it sometimes grabbed an earlier tagged draft instead of the final answer.

The `evaluate_single_task` function in the Claude Cookbook "Tool evaluation" notebook (September 10, 2025; Python, `claude-sonnet-4-6`) handles both cases with one helper, applied to the `response`, `summary` and `feedback` tags:

```python
def _extract_xml_content(text, tag):
    pattern = rf"<{tag}>(.*?)</{tag}>"
    matches = re.findall(pattern, text, re.DOTALL)
    return matches[-1].strip() if matches else None
```

The `re.DOTALL` flag lets the match run across line breaks. When a tag appears more than once, `matches[-1]` selects the last occurrence, and `strip()` removes surrounding whitespace. A tag that never appears yields `None`. If Samir sees `None` as a task's actual answer, the agent's final text contained no complete `<response>` block.